**Easy versus hard, consistency versus luck: two contrasts drawn by Respiro's creator**

Kostiantyn Vlasenko, who created the stress management iOS app Respiro with Claude Code, drew two contrasts in his answers to the Claude Code Day Zero Questionnaire, a set of questions for founders included in Anthropic's May 1, 2026 profile of him.

*Building compared with communicating*

| | Building a product | Communicating its value |
|---|---|---|
| Vlasenko's verdict | The easy part | Much harder |
| His explanation | It is surprisingly easy today to build something high-quality, especially with tools like Claude | The real challenge is getting people to understand why it matters and why they should care |

He said he wished he had realized this earlier. In a separate answer, he described one public channel that he was using at the time: a Threads account that he actively ran. There he posted what he was building, his experiments and his Claude workflows, and he helped other people set up systems of their own.

*Consistency compared with luck*

Asked who or what inspires him, Vlasenko named two people from very different fields.

| | LeBron James | Warren Buffett |
|---|---|---|
| Traits Vlasenko cited | Discipline, consistency, long-term mindset | Patience, consistency, clarity of thinking over decades |

Consistency is the trait that appears on both lists. Vlasenko said that James did not rely on talent alone and built his career through relentless focus and execution. He summed up the answer in one sentence: "I really admire people who achieve greatness not by luck, but by staying consistent for a very long time."